Maintaining a separate "AWS calendar" of model launches and shutdowns seemed necessary to the engineer running a screenplay-feedback service, who also truncates scripts more aggressively on AWS just in case. On Claude Platform on AWS, neither habit is needed, because the platform follows the first-party Claude API in three respects.

New models typically launch on Claude Platform on AWS the same day they reach the first-party Claude API. The word is "typically," so a launch-day plan should still confirm availability. Deprecation and retirement dates follow the first-party lifecycle schedule, so one calendar covers both. Context-window sizes, meaning how much text a model can work with in a request, are identical model for model. The engineer can reuse the first-party per-model limits when deciding how much of a screenplay to send.